Three steps happen the first time an iOS or macOS app uses Claude on a given device under App Attest: a challenge is requested from Anthropic, the device is attested through Apple's `DCAppAttestService`, and the verified attestation is exchanged for an access token. Later, expired tokens are replaced with new ones. None of this needs hand-written attestation code, because the beta Swift package Claude for Foundation Models runs the whole sequence by itself.